**I'm writing a parser for the permissions on Claude Enterprise custom roles. What shape is each entry?**

Every row from `GET /v1/organizations/rbac_roles/{rbac_role_id}/permissions` has the type `rbac_role_permission` and pairs a `resource` with an `action`. The `resource` is what the permission applies to: the organization's product features, a connector tool, a connector OAuth scope, one connector, or every connector. The `action` is what the role is granted on it.

Fields inside `resource` depend on its `type`, so branch on that. An `organization` resource has `organization_id`. A `connector_tool` resource has `connector_id` and `tool_name`:

```json
{
  "type": "rbac_role_permission",
  "resource": {
    "type": "connector_tool",
    "connector_id": "mcpsrv_01WxYzAbCdEfGhIjKlMnOp",
    "tool_name": "search_tickets"
  },
  "action": "use"
}
```